`match` is the object in a Claude Workload Identity Federation (WIF) rule that describes which AWS STS tokens the rule applies to. Its `subject_prefix` is compared with the token's `sub` claim, where the calling role's ARN appears as `arn:aws:iam::<account>:role/<role-name>`. Its `audience` is the audience that the workload passes to `GetWebIdentityToken`.

```json
"match": {
  "subject_prefix": "arn:aws:iam::123456789012:role/inference-worker",
  "audience": "https://api.anthropic.com"
}
```